**What a beta header is for**

*I'm new to Claude Platform, and a tutorial told me that the feature I want needs a "beta header". What does that actually do for me?*

A beta header is how you get early access on Claude Platform. It lets you use experimental features and new model capabilities that haven't yet become part of the standard API.

Claude Managed Agents is a concrete case. Its agent configurations, which are reusable, versioned definitions of an agent's model, system prompt, tools, MCP servers and skills, are in beta on every model. Using them requires the beta header `managed-agents-2026-04-01`, which opens up the feature while it's still in that pre-standard stage.